`voyage-4` sits between two siblings in the latest generation of text embedding models from Voyage AI by MongoDB. It is optimized for general-purpose and multilingual retrieval quality and balances quality with efficiency. `voyage-4-large` delivers the best general-purpose and multilingual retrieval quality, while `voyage-4-lite` is optimized for latency and cost. Each of the three has a context length of 32,000 tokens and an embedding dimension (vector length) of 1024 by default, with 256, 512, and 2048 also available. In Python:

```python
import voyageai

vo = voyageai.Client()

texts = ["Sample text 1", "Sample text 2"]

result = vo.embed(texts, model="voyage-4", input_type="document")
print(result.embeddings[0])
```